The Worksheet tasks row of the ELA Tier Design table in the `k12-lesson-differentiation` skill is written last and holds at most 40 words per cell. To fill a cell, the skill reads that tier's final student material from top to bottom and names every printed task in order, including tier-only add-ons, the exit ticket, the "If you finish early" anchor task and the Reflect prompt. Items are listed, not restated. Nothing unprinted may be named, so no "on request" supports and no organizer the material dropped, and one tier's cell is never copied into another.